**Working out customer reach and user profile count**

Two planning questions come up for a business offering its customers Enterprise Frontier Safeguards (EFS), or zero data retention (ZDR) on certain models: who can be served, and how many user profiles are required? Both answers on Claude Platform follow from one label. An offering that leaves instructions to Claude and Claude's output open-ended is promptable, one that reliably limits either is non-promptable, and that classification governs the customer reach and the profile count.